Each morning, a fleet-maintenance software company opens a spreadsheet to decide which trucking clients use which Claude API workspace. The clients apply to Anthropic directly for zero data retention (ZDR) on Covered Models, and the company wants one reliable input in place of the sheet.

That input is already on each client's user profile, the record the platform creates per end customer. Retrieve the profile by its ID and read `programs.efs.features.data_retention_exemption.status`. When the value is `active`, the end customer's requests go through the workspace with ZDR. When it is any other value, or the status is missing, they stay in the workspace with 30-day retention.

One limit applies even to `active`: if the end customer also serves Claude to its own customers, only its internal use goes to the ZDR workspace, and the other requests keep 30-day retention.